**Prompt tuning versus component selection in the breakouts**

Prompt tuning is where the real work of a breakout lies, according to Anthropic's Agent SDK workshop (`anthropics/agent-sdk-workshop`). A breakout has you build an agent by picking pre-built tools and sub-agents and writing a system prompt, both in `config.py`. The picking part, component selection, usually stabilizes in the first 10 minutes.